**Coding in the desktop app against a Google Cloud project**

Two people want to work in the **Code** tab of the Claude Desktop app using Google Cloud's Agent Platform (formerly Vertex AI). Mei is a data analyst whose employer installed the app on her laptop. Tomás is a freelance developer who downloaded it himself. Both have found the Agent Platform instructions for Claude Code and wonder whether those apply.

The Code tab needs different setup steps, and the steps depend on who installed the app. Because Mei's organization installed Claude Desktop, she asks her administrator to configure the app for Agent Platform. Tomás installed Claude Desktop on his own, so he follows the single-machine setup steps and enters the connection and model values for Agent Platform himself.